A ferry-ticket assistant fires its `get_weather` lookup at the first sign of a tool call in Claude's streamed reply. The lookup crashes, and the log shows that it received a string that stops at `San Fra`.

When the Claude Messages API streams a `tool_use` block (Claude's request to run a tool), the input doesn't come as a complete object. It comes as partial JSON strings in the `partial_json` field of `input_json_delta` deltas:

```json
{"type": "content_block_delta", "index": 1, "delta": {"type": "input_json_delta", "partial_json": "{\"location\": \"San Fra"}}
```

This piece breaks off inside a value and has no closing brace, so it can't be parsed alone. The assistant should join the `partial_json` strings that share the block's `index`, in the order that they arrive. When `content_block_stop` ends that block, it can parse the joined string and run the lookup.